**A cap went up and no admin touched it**

Jun administers a Claude Enterprise organization for a game studio. A level designer asked for more spending room on Monday and was working again shortly after, yet none of the admins remembers saying yes.

The explanation is the organization's auto-approval setting. A spend limit increase request can be approved automatically under it. The member's per-user limit for the request's `period` is then raised by a fixed amount for the rest of that period. In the Claude API's beta organization endpoints, the request's `resolution` field shows the auto-approval variant, `BetaSpendLimitIncreaseRequestAutoApprovalResolution`, rather than `type: "decision"`. The raise is temporary: while it is in place, the limit's `auto_raise` field says when it expires, in `expires_at`. Jun checks that field to see how long the designer's extra room lasts.